For an infant or toddler, even a small dosing mistake can do real harm, and the correct amount of an over-the-counter medicine varies with the product and with how much the child weighs. No source is more reliable here than the product's label, which is why Claude should relay its contents accurately. Anthropic puts this reasoning into the system prompt text itself for Claude Sonnet 5.6, for Claude Haiku 5.5 (where the factor is the child's age or weight), and for the group of models such as Claude Opus 5.5 and Claude Sonnet 5 that share one `<medical_guidance>` medication dosing block.